An engineering director is preparing a budget request for an AI coding tool, and the finance team wants figures from a company that has already adopted one. He needs numbers he can attribute.

Anthropic's October 28, 2025 article "Fix software bugs faster with Claude" reports three results for Ramp, a customer using Claude Code, Anthropic's command line tool for agentic coding:

- More than 1 million lines of AI-suggested code in 30 days
- An 80% reduction in incident triage time
- 50% weekly active usage across engineering teams

Each figure addresses a different question: how much code was suggested, how much faster incidents were triaged, and how widely the teams used the tool each week. In his request he should cite them as Ramp's results as reported by Anthropic, and keep the 30-day period attached to the line count.